**End-to-end evaluation in the Claude Cookbook RAG guide**

The end-to-end evaluation in the Claude Cookbook guide "Retrieval augmented generation" (published July 2, 2024) scores a RAG system's final answers across 100 questions. RAG, or retrieval augmented generation, has Claude answer from retrieved documents. For each question, an LLM judge compares the Generated Answer with a reference Correct Answer. The recorded run used Claude 3 Haiku for generation and Claude 3.5 Sonnet as the judge. Each verdict comes back as XML, with `true` or `false` inside `<is_correct>`:

```xml
<content>
<explanation>...</explanation>
<is_correct>true</is_correct>
</content>
```